**Q: Our README already explains a lot about the project. Should I copy it all into CLAUDE.md so Claude Code can see it, or is there some way to link it?**

You can reference it instead. Inside CLAUDE.md, the Markdown memory file that Claude Code reads when a session starts, write the @ symbol followed by the file's path:

```markdown
## README.md

Please read if you need more info: @README.md
```

The `@README.md` part is what points Claude to the document. Use the same pattern for any other documentation in your project that you want Claude to reference: an @ symbol, then the path of the file.